Identity verification on Claude is a process that Anthropic uses to confirm who is using Claude. It serves three purposes: preventing abuse, enforcing Anthropic's usage policies, and complying with legal obligations. Anthropic's reasoning is that responsibility with powerful technology begins with knowing who the users are. The data that a person submits in the process is used only to confirm who that person is, and not for any other purpose.